The `supplier-quote-request` skill in Claude for Manufacturing takes its candidate suppliers from the plant's approved supplier list. Claude is instructed to flag unapproved suppliers and single-source suppliers loudly. Once the buyer has sent the request for quote, the skill tracks responses against the due date and writes chase drafts, which are follow-up messages for the buyer to send. It does not close on silence.